Distributed trace linking for Claude Code's SDK and headless sessions arrived in release 2.1.110, when those sessions started to read `TRACEPARENT` and `TRACESTATE` from the environment. Arbitrarily large timeout values stopped being accepted in the same release, as the Bash tool enforced its documented maximum. Scheduled tasks that had not yet expired were also brought back to life by `--resume` and `--continue`.